**How Qualified Health's platform determines eligibility**

Qualified Health's platform, built with Claude Sonnet 4.5, integrates fragmented clinical data. Examples include notes, laboratory results, imaging and procedural records. It then applies precise, guideline-based clinical criteria to that data to determine which patients are eligible, and it does so across a broad set of cardiology practices. Anthropic describes this process in its case study on Qualified Health and the University of Texas System.